**Is there any route at all to message text in the Compliance API for workloads that run on a Claude Console API key?**

Just one: flagged messages returned by the Safety Cases API. Apart from those, Claude Console workloads and Claude API workloads authenticated with an API key expose no message content through the Compliance API.

The Activity Feed won't fill the gap. It covers these workloads with administrative and resource events, recording who did what and when, and it never holds prompt or response text. The chat, message, file, and session endpoints do return content, using a Compliance Access Key with `read:compliance_user_data`, but they serve Claude Enterprise content only.